Every pitch season, a new-business lead at a consultancy finds that bids take too long to assemble, and his board asks whether any comparable firm has measured a speed-up from AI. Anthropic's case study on TRY, the Norwegian advertising and marketing group, reports one. With Claude Enterprise, TRY achieved 40% faster proposal development, which the case study says improved its competitiveness. The same account states that TRY implemented over 50 use cases across its creative, strategy and technical teams, so proposals were one application among many. For his board paper, the two figures to quote are 40% faster proposal development and over 50 use cases, both attributed to Anthropic's case study about TRY.